Prompt caching works in the Claude Message Batches API, which processes Messages API requests asynchronously. The marker `"cache_control": {"type": "ephemeral"}` goes on the text block that contains the large shared document, inside a single `system` list. In Python, that list is built once and passed as `system=shared_system` in each request of the batch.

```python
shared_system = [
    {"type": "text", "text": "You are a literary analyst."},
    {
        "type": "text",
        "text": large_document_text,
        "cache_control": {"type": "ephemeral"}
    }
]
```